**Q: We run self-hosted Claude Managed Agents and want a report generated every night. Do I need to build my own cron setup for that?**

With the server's built-in roles, you don't. Self-hosted Claude Managed Agents has scheduled deployments, which run an agent at set times so that recurring work happens without anyone starting it. Each time a run comes due, your self-hosted server starts a new session for it.

A nightly report is a typical case: the work repeats, and you would rather not maintain a scheduler of your own. One condition applies. Scheduled deployments aren't available when your own authorization service replaces the built-in roles, and in that setup a scheduler such as cron has to start each session.